**What's the URL for a session's trace?**

I'd like my C# app to log a link to the trace of each Claude Managed Agents session. Also, our API key belongs to a workspace we made ourselves. Does that change the link?

**Answer:** It does change one segment. The trace of a Managed Agents (beta) session is at `https://platform.claude.com/workspaces/default/agents/sessions/{session.ID}`, and you can print it right after `client.Beta.Sessions.Create` returns the session:

```csharp
Console.WriteLine($"Trace: https://platform.claude.com/workspaces/default/agents/sessions/{session.ID}");
```

The `default` in the path is correct when the API key is in the Default workspace. Yours is in a different one, so put your workspace ID in place of `default` and leave the rest of the URL as it is.